Jonas, an account manager, pastes the same background about his clients into every new Claude chat because Claude doesn't seem to carry anything over. He asks his administrator whether that is switched off for the company.

The administrator can check with the Claude Compliance API. In the response of `GET /v1/compliance/organizations/{organization_id}/settings`, the boolean `memory_enabled` reports whether Claude remembers context from each member's own past chats. It corresponds to the admin setting "Enable memory for your team".

The setting has a clear boundary: it does not apply to searching past chats, so its value says nothing about whether Jonas can search earlier conversations. The endpoint shows the organization's enforced state after all policies are applied, and limits that come from a member's role are not reflected in it.